**We shipped v2 of our desktop client with a better system prompt. Users reopen old chats in it. Which prompt do those chats send?**

The old one, byte for byte. On models with preserved thinking, such as Claude Fable 5.1 and Claude Fable 5.2, the Claude API verifies replayed `thinking` blocks against the `system` prompt that produced them. Render the prompt once when the conversation starts, store those bytes with it, and resend them on every request, whatever client version, deploy, restart or template update has happened since. The v2 prompt takes effect at three deliberate boundaries only: a new conversation, a reset the user invokes, or a request after compaction that sends no thinking blocks.